Four stages in a fixed order describe a session in a multi-platform Zoom Video SDK product: init first, then join, then media, and leave at the end. When Android, iOS, macOS, and Unity builds all follow `init -> join -> media -> leave`, their session state machines stay consistent with one another. Keeping them that way is a recommendation of "Native Video SDK Multi-Platform Delivery", a use-case guide in the Zoom plugin for Claude that aims to keep session behavior aligned across those platforms.